Anthropic's page for the webinar "Claude in Microsoft Foundry: control the cost, prove the value," scheduled for November 12, 2026, describes measuring ROI (return on investment) by connecting spend to outcomes. It gives examples for two cases. For API workloads, the example is cost per completed task. For developer teams, the examples are commits and pull requests.